Hassan is on call for a logistics company's Python agent. To survive failures of the main Claude model, he wrote a retry wrapper that catches the error and reruns the job with a second model, then a third.

`ClaudeAgentOptions` in the Python Agent SDK has fields for this. `model` takes a Claude model alias or a full model name. `fallback_model` names the model to use if the primary model fails, and it accepts a comma-separated list. Its type is `str | None`, so several names go into one string rather than a Python list. Both fields default to `None`.

```python
from claude_agent_sdk import ClaudeAgentOptions


def build_options(primary: str, backups: list[str]) -> ClaudeAgentOptions:
    return ClaudeAgentOptions(
        model=primary,
        fallback_model=",".join(backups),
    )
```

Beta features are enabled separately through `betas`, a `list[SdkBeta]` that defaults to `[]`.